Trial participants may take other medications while receiving a study intervention, so a protocol has to say which are allowed. One list permits standard of care for the underlying disease, supportive care, drugs for comorbidities and rescue therapies for breakthrough symptoms; it generally allows vitamins and supplements as long as they are documented, and over-the-counter products unless they are contraindicated. That list is the guidance for Section 6.6, Concomitant Therapy, targeted at 50 lines, in the clinical-trial-protocol skill from Anthropic's GitHub repository anthropics/healthcare.